An operations consultant is reviewing a client's business snapshot and wants to know why one section turned red, where each metric came from, and what tends to break.

The snapshot comes from the business-pulse skill in Anthropic's small-business plugin, which keeps those details in five reference files:

- `reference/data_sources.md` maps each connector tool to its metric, with fallbacks.
- `reference/thresholds.md` holds the green, yellow and red cutoffs, tunable per owner.
- `reference/output_template.md` gives the exact markdown structure, with the instruction "do not deviate."
- `reference/gotchas.md` lists known failure modes, such as QuickBooks states, Gmail auth and Slack write.
- `reference/v2_sources.md` maps added sources such as Shopify and the ledgers.

For the red status, the consultant would open the thresholds file. The origin of a metric is in one of the two mapping files, and known breakages are in the gotchas file.